Task 2 (Financial Modeling) of the initiating-coverage skill, found in Anthropic's anthropics/financial-services repository on GitHub, sets size targets for the Excel model it produces. The Income Statement should have 40-50 line items. The Revenue Model tab has two targets: 20-30 rows for the breakdown by product and 15-20 rows for the breakdown by geography.